Writing to `/mnt/session/outputs/` lets a Claude Managed Agents (beta) agent hand back a modified input. Mounted files are read-only copies, so in-place edits are not possible. The agent can save the new version in that directory, and it becomes available through the Files API, scoped to the session. In Python:

```python
files = client.beta.files.list(
    scope_id="sesn_abc123",
    betas=["managed-agents-2026-04-01"],
)
for file in files:
    print(file.id, file.filename)
```

Filtering by `scope_id` requires that beta header. On Amazon Bedrock, sessions get files without the Files API.